**Q: We already send `X-Client` through `inferenceCustomHeaders` in Claude Desktop on 3P. If I give a usage tag the same header name, which value wins?**

The tag's value wins on requests that have the tag. A usage tag's header replaces a header of the same name from `inferenceCustomHeaders` or from a credential helper. A request without the tag keeps the original header, so untagged work still sends your existing `X-Client` value. The replacement holds what the user chose, so don't grant access by it, and don't give a tag the name of a header that carries a credential, such as `Authorization`. Usage tags are in beta, and the tag's `header` field requires Claude Desktop 19.28495.1 or later.